**Q: I maintain a patch to anthropic-sdk-python that has to support older user callbacks lacking a newer parameter. What is the accepted way to detect what a callable accepts?**

The repository's CLAUDE.md contributor guide prefers typing the input and branching on the type, and it lists reading a signature when a type would do as a design mistake. It does accept that reading a callable's signature is sometimes needed for backwards compatibility, and a callback written before a parameter existed is its example. `accepts_force_refresh` in `lib/credentials/_cache.py` reads a signature for this reason.

When you do need the signature, use `signature_without_evaluating_annotations` from `_utils`, not `inspect.signature`.